A backend developer named Tomasz is moving a support-ticket summarizer from the `Anthropic` client in the Python SDK to Claude served through Google Cloud. Expecting the cloud route to name models differently, he has started writing a lookup table that translates each model name.

The table is unnecessary. `AnthropicGoogleCloud`, the Anthropic Python SDK client for Claude Models on Google Cloud (Anthropic managed), takes the same first-party model identifiers as the `Anthropic` client. A string such as `claude-haiku-5-5` stays exactly as it was. What Tomasz changes is the client, which authenticates with Google Cloud IAM credentials:

```python
from anthropic import AnthropicGoogleCloud

client = AnthropicGoogleCloud(
    project="your-gcp-project",
    location="us-central1",
    workspace_id="wrkspc_...",
)

message = client.messages.create(
    model="claude-haiku-5-5",
    max_tokens=1024,
    messages=[{"role": "user", "content": "Hello!"}],
)
```